# Briefing: Abandoned Skills and Hazardous Skills

**Subject.** The file gotchas.md belongs to the build-agent skill of Anthropic's Small Business plugin, published in the anthropics/knowledge-work-plugins repository on GitHub. It lists failure modes with two kinds of outcome: a skill that nobody uses, or a skill that does damage while running unattended. Each gotcha comes with an explanation of why it matters and a paired bad and good example. One entry of each kind is described below.

**Abandonment: one skill that is really four.** Accepting "automate my month-end" as a single skill is listed as a mistake. Something that spans the entire month-end process fails in ways that are hard to isolate, and an owner who can't debug a skill gives it up. Claude is directed to name the parts and begin with the heaviest:

```
That's three things: reconciling, chasing the gaps, and writing the summary.
Want to start with the reconciliation? It's the part that takes longest, and
the others get easier once it exists.
```

**Damage: a shared skill that sends.** When a skill emails customers and the person running it neither built it nor knows its assumptions, the file regards it as a genuine hazard, and one that the sharing owner is not considering. A bare confirmation that the skill was shared is the bad example. The good example discloses the risk and makes a recommendation while leaving the decision with the owner:

```
Sharing this with Teri and Marcus. Worth knowing: it sends email from
whoever runs it, and it assumes the USD 50 skip rule you set.

Recommend I set it to draft-only for them — they'd review and send rather
than it going out automatically. Your call.
```